**The prefix check can fail with matching `system`, `tools`, and `messages`**

The prefix check in Claude's preserved thinking tests whether the content before a thinking block is what the block recorded. It can fail even when your comparison of those three fields finds nothing. Suspect:

- an image or document URL whose content changed
- an MCP server whose tool list changed
- a thinking block that was left out, moved, or put back

If you have no request logs, send the Claude API request again with `prefix_mismatch_behavior` set to `"error"` (beta header `thinking-binding-controls-2026-08-01`), and read the sentence that says what differs, if there is one.